**Same-machine message size cap in Claude Code**

The size cap on cross-session messaging limits how large a message can be when Claude sends it to another Claude Code session on the same machine. Claude Code measures the message in its serialized form and refuses it once that form passes about a million characters. The refusal names the exact sizes involved. Delivery is not partial: when a message is refused for size, nothing reaches the receiving session. The cap is a property of the messaging channel and applies wherever the feature runs.